Natalia is scheduling an app update for a logistics firm. Months ago she set old conversations to expire, yet many are still on people's laptops, and a few planners have come to rely on them.

She needs to act before the rollout. If `chatSessionRetentionDays` or `taskSessionRetentionDays` is set in Claude Desktop on third-party (3P), Claude Desktop 6.28899.2 and later delete idle chats and tasks that earlier versions keep past the set period. The app can delete many at once, shortly after it first starts on 6.28899.2 or later. Users see no notice, and deleted sessions can't be recovered.

If Natalia wants those sessions deleted, she does nothing. To keep the planners' sessions, she makes the configuration change that keeps some users' sessions before their devices update. The `sessionRetentionHold` key won't serve, because Claude Desktop stopped reading it on December 17, 2026.